When a vendor is being onboarded or is up for renewal, an in-house legal team may need to know which agreements are signed and which are absent, for instance the MSA (master services agreement), DPA (data processing agreement) and SOW (statement of work). The team may also want to see which expirations are near and which obligations survive. Anthropic's Legal Productivity Plugin covers these cases with its vendor-check skill.